Showing who buys from a company and how it reaches them takes two sets of facts in an equity research initiation report. One describes the buyers: their total count, their split across Enterprise, Mid-Market and SMB (small and medium-sized business) segments, their geography, and case studies or testimonials. The other describes selling: channels, the sales cycle and customer acquisition cost (CAC), distribution partnerships and marketing strategy. The initiating-coverage report template in Anthropic's anthropics/financial-services repository places both under Customers & Distribution.